The shadow period in Anthropic's On-Call Kit is a stretch when the alert-watch routine posts to a review channel. In the fictional web-shop example, week 1 had 11 alerts and 2 misses, both webhook-lag cases where the reference lacked a check humans always ran from muscle memory: queue-consumer restarts. The playbook was amended by PR with one new correlation-table row, provenance `seen 2×`. After week 2 (8 alerts, 8 helpful), shadow exited and alert-watch was repointed at the live threads. Paging stayed human for another month by choice.